**Q: Does the Zoom plugin for Claude have a list of which OAuth permissions go with which Zoom APIs, or do I have to look that up myself?**

It has one. The Zoom plugin lives under `partner-built/zoom-plugin` in Anthropic's knowledge-work-plugins GitHub repository, and it includes a reference file at `skills/oauth/references/classic-scopes.md`. That file lists Zoom's classic OAuth scopes, grouped by category (Account, Billing, Calendar, Tasks, User and others). Each scope, such as `account:read:admin` or `tasks:read`, appears with a short description and the APIs associated with it. The file names Zoom's own developer documentation as the origin of the list: https://developers.zoom.us/docs/integrations/oauth-scopes/.